A developer who wants an application to offer subscription plans, control access to features and cap usage can find a plugin for that purpose in the Claude Marketplace. The work can happen on the developer's own server, or it can happen in a sandbox instead. The plugin that covers these plans, access rules and limits is called Pmitz.